Children and other vulnerable populations are among the study population characteristics to consider when drafting the adverse events part of a clinical trial protocol, together with the risks posed by the study intervention and by other study procedures. Authors are advised to work on this material with the study's Medical Monitor. That advice appears in Section 8.3 of the NIH/FDA clinical protocol template bundled with the clinical-trial-protocol skill in Anthropic's anthropics/healthcare GitHub repository.